**Q: We've held off on putting Anthropic's Files API into production because it was labeled beta. Is that still the case?**

No. Anthropic announced in its changelog that the Files API is out of beta, along with the Skills API and Enterprise user management. All three are now stable APIs, and Anthropic says developers can build on them as such.

In practice, requests to `/v1/files` and `/v1/skills` no longer need beta headers, although requests that still send them keep working. For Enterprise user management, the Admin API's group and custom role endpoints no longer need the `ce-user-management` header. The Files API also gained two features with the change: page-based pagination and an optional expiration for files.